A backend developer has spent the morning in one very long Claude Code conversation in the terminal, well past 200K tokens, and is about to leave for lunch and a meeting. She wonders whether her first message after the break will force the whole history to be processed again.

Claude Code 2.1.299 added idle compaction in the terminal for this case. When a conversation of 200K+ tokens sits idle for about 54 minutes, Claude Code compacts it. The timing follows from the prompt cache, which lasts one hour: compaction happens before that cache expires, so her next message doesn't reprocess the entire conversation. Both conditions have to hold. A conversation under the 200K-token minimum is not compacted this way, and neither is one she returns to after only half an hour.